**The `ip_ranges_version` field**

`ip_ranges_version` is an opaque string returned by the Claude API's beta Get IP Allowlist endpoint, `GET /v1/organizations/ip_allowlist`. It identifies the version of `ip_ranges`, the array of allowed CIDR ranges, at the time of the read. Its use comes later: a client sends it along with a replace of the allowlist, so that the replace cannot overwrite a change made since that read.

```json
"ip_ranges_version": "308c1d686d21b8f5ba8ad995ce27a5c68ffb2278b0979e6446406b4fdb02a5ae"
```